Yuki teaches a web development bootcamp where students work in different frameworks. For a video chat assignment, she wants to hand each of them a working project to study, plus something for the server side that issues tokens.

Zoom publishes official sample repositories for the Video SDK UI Toolkit under github.com/zoom, and the ui-toolkit skill of the partner-built Zoom plugin in Anthropic's knowledge-work-plugins repository lists them. React students get videosdk-zoom-ui-toolkit-react-sample, which features Hooks and TypeScript. Vue.js students get videosdk-zoom-ui-toolkit-vuejs-sample, which features the Composition API. For Angular there is videosdk-zoom-ui-toolkit-angular-sample, with Services and Guards. Students using no framework get videosdk-zoom-ui-toolkit-javascript-sample, in vanilla JS.

The server piece is videosdk-auth-endpoint-sample, which handles JWT generation in Node.js. It matters for every group, since the skill requires generating the JWT server-side and never exposing the SDK secret client-side.